**What a ROUGE score reports about a generated summary**

A ROUGE score compares two texts: the summary that Claude generated and a reference summary that an expert created for the same legal document. The score reflects how much the two overlap. Its main emphasis is recall, which makes it a useful measure of content coverage. In an evaluation of a legal summarization prompt on the Claude API, ROUGE is one candidate metric, alongside BLEU scores, contextual embedding similarity, LLM-based grading and human evaluation. Because it is a comparison, it depends on having an expert-created reference summary available.